"I sent one request and got no confirmation," says a developer wiring a veterinary clinic's appointment form to Claude. Her script calls the API once and stops.

Even the smallest tool-using program on the Claude API needs two `client.messages.create` requests. It has one tool, one user message, one tool call and one result. The first request returns Claude's call to the tool. Her code runs the booking, and the second request delivers the outcome so Claude can write the final answer. In Python, with `client`, a `tools` list and her own `book` function already defined:

```python
question = {"role": "user", "content": "Book a checkup on March 30, 2026 at 10am for 30 minutes."}
response = client.messages.create(
    model="claude-opus-5-6", max_tokens=1024, tools=tools,
    tool_choice={"type": "auto", "disable_parallel_tool_use": True},
    messages=[question],
)
tool_use = next(block for block in response.content if block.type == "tool_use")
result = book(tool_use.input)

followup = client.messages.create(
    model="claude-opus-5-6", max_tokens=1024, tools=tools,
    tool_choice={"type": "auto", "disable_parallel_tool_use": True},
    messages=[
        question,
        {"role": "assistant", "content": response.content},
        {"role": "user", "content": [{"type": "tool_result",
            "tool_use_id": tool_use.id, "content": json.dumps(result)}]},
    ],
)
```